**Q: My instinct is to keep the code that runs a model sweep apart from the code that draws the charts. Sensible, or needless extra files?**

Sensible, and the eval-audit-and-sweep guide from the "Picking the Right Model" workshop says two scripts usually pay off. The runner takes a trial identifier (an environment variable is fine) and writes one `sweep_results_<trial>.json` per trial. It is safe to re-invoke because completed cells, the model-and-settings combinations already measured, are skipped. The plotter only globs those JSON files, averages across trials and draws. With that split, iterating on a plot costs nothing, and adding or swapping a model later reruns only the missing cells.